`last_activity_date` describes a whole group rather than one person when a List User Activity request uses `group_by[]`. On this Claude API endpoint (`GET /v1/organizations/analytics/users`, Claude Enterprise plan, `read:analytics` scope), the only supported grouping is `group_by[]=rbac_group_id`, which aggregates members per RBAC (role-based access control) group. A grouped row's `last_activity_date` is the latest day on which any member of the group was active; in single-day mode it is the requested `date`. Organizations without last-activity reporting enabled do not get the field.